**What an audit-prep prompt has to include**

Hana, the IT manager at a logistics firm, has typed "organize these files for our audit" and paused before sending it. She suspects that the request says too little about how the files should be grouped.

With Claude Cowork in the Claude desktop app, a compliance audit prompt needs the audit scope or the control framework, meaning the set of controls that the audit checks. Claude categorizes the documents against it. Hana can add, for example, that this is a SOC 2 audit and that its scope covers security, availability and confidentiality.

Once she has supplied that and given Claude access to the folder, Claude categorizes everything, renames the files to match, and flags gaps in the documentation. Hana can move on to other work while the task runs.